When a request to Claude calls for an interactive tool, such as an anatomy explorer with clickable structures, the result typically shows up in its own window beside the chat, rendered and usable right away. Claude usually chooses this format automatically for such requests. A standalone, interactive output of this kind, kept in a dedicated window next to the conversation, is called an artifact.